**Q: Does the clinical-trial-protocol skill cite comparable trials with their ClinicalTrials.gov numbers? I believe it does, but I want to confirm the format.**

It does. In the References section defined by Step 4 of this skill from Anthropic's anthropics/healthcare repository, similar trials that informed the protocol design are cited with authors, title, journal, year, volume and pages, followed by the trial's NCT identifier on ClinicalTrials.gov. The template reads:

```
[Authors]. [Title]. [Journal]. [Year];[Vol]:[Pages]. ClinicalTrials.gov Identifier: NCT[number].
```

Background literature is a separate category for key publications on the disease, the intervention's mechanism and prior studies. For those entries the skill specifies a standard citation format, either AMA or Vancouver style.